Once a session, vault, vault credential, agent, deployment, environment or memory store has been deleted in Claude Managed Agents, the API holds nothing further to retrieve about it. A handler that fetches the resource on every delivery therefore needs a separate branch that acts on the event alone and regards it as the last word. The types that belong in that branch are `session.deleted`, `vault.deleted`, `vault_credential.deleted`, `agent.deleted`, `deployment.deleted`, `environment.deleted` and `memory_store.deleted`. The thin payload still supplies the event type and resource IDs to act on.